AnythingMCP's listing in the Claude marketplace gives five sample questions for trying the plugin, which turns business APIs into tools Claude can use. They are: "What is the 10-year Bund yield today?", "Is DE811569869 a valid EU VAT number?", "Show my open weclapp quotations older than two weeks.", "Which Etsy listings sold last week?" and "Any active civil-protection warnings in Germany right now?" The listing presents them under the heading "Try asking".